# Acceptance tests for an LLM gateway serving Claude Desktop on 3P

An LLM gateway sits between Claude Desktop on 3P (third-party) and the model provider. The baseline requirement is that it implements the Messages API, which affects every session. Beyond that, four tests show whether the gateway passes the provider's behavior through intact.

| Test | Action | Passing result |
|---|---|---|
| Streaming | In a terminal, run a streaming `POST /v1/messages` request with `curl -N` against the hostname clients use | Events print as they are generated, not in one burst at the end |
| Prompt caching | Read the usage fields that the gateway returns or logs for Claude Desktop traffic | After a session's first request, `cache_read_input_tokens` is well above zero on most requests |
| Usage forwarding | Compare the `usage` object in the gateway's upstream response log with the one the client receives for the same request | The two objects are identical |
| Error forwarding | Send an oversized request through the gateway | The client receives the provider's status code and error body |

The caching test is judged over a session and not on a single request. The result that calls for action is `cache_read_input_tokens` at zero on every request, and the response is to review the gateway's request transformation and caching settings.

The usage test needs two records of one request, one from the upstream side and one from the client side. Any difference between them is a failure.

The error test checks two things. The status code has to be the provider's, and the error body has to be the provider's as well.